**Word replacements compared with phrasing templates for describing a deal**

The IB Terminology Reference offers two kinds of help for writing about a transaction in investment banking (IB) materials. The file belongs to the ib-check-deck skill of the pitch-agent plugin in Anthropic's GitHub repository anthropics/financial-services. A replacement starts from a casual phrase and names its IB standard form. A template is a preferred phrasing pattern that the writer completes.

**Replacements for deals, valuation, profit and cost**

| Casual wording | IB standard |
|---|---|
| "they bought the company" | "the company was acquired" |
| "big deal" | "transformative transaction" |
| "good fit" | "strategic fit" or "compelling strategic rationale" |
| "cheap valuation" | "attractive valuation" or "valuation discount" |
| "expensive" | "premium valuation" |
| "make more money" | "enhance profitability" or "drive margin expansion" |
| "cut costs" | "implement cost optimization" or "drive operational efficiencies" |
| "help with" | "support" or "facilitate" |

Three of these casual phrases have a single standard form, while the other five offer a choice of two.

**Templates for strategic rationale**

The reference prefers three phrasings under the heading of strategic rationale. "Compelling strategic fit driven by..." and "Attractive value creation opportunity through..." both end open, leaving the writer to supply the driver or the means. "Synergy potential of $Xm from [specific sources]" has two slots, one for a dollar amount and one for where the synergies come from.

**Where the two overlap**

The phrase "good fit" shows the difference. The replacement changes only the wording, giving "strategic fit". The template "Compelling strategic fit driven by..." uses the same term but remains unfinished until a reason follows it.